**Literal instruction following in Claude Opus 5 review prompts**

Phrases such as "only report high-severity issues" or "be conservative" carry a risk in a code review prompt for Claude Opus 5. The model might take the instruction literally and report less as a result. The better pattern splits the job in two: ask Claude Opus 5 to report everything it finds, then filter those findings in a separate pass. Limits on severity belong in that second step, not in the review prompt.